Can a CI workflow create its own federation rules on the Claude API with the Anthropic Terraform provider? Not when its rule grants `workspace:developer`. That scope covers resources inside the workspace and excludes organization resources: workspaces, service accounts, federation issuers and federation rules. Having a service account grants nothing by itself, since permissions come from its workspace memberships and the rules targeting it. Each token is limited to what the rule's `oauth_scope` and the account's `organization_role` (optional, `developer` by default) both permit.